A research director at a trade association has a project that will run for many hours, and she wants to hand it off and attend to other things while it proceeds. She asks which of Anthropic's models was designed for that kind of job.

Anthropic's answer appeared in its article "Working with Claude Fable 5 in Claude Cowork," published July 16, 2026. The article described Claude Fable 5 as Anthropic's most capable generally available model and said it was built for long-running, complex and asynchronous work. Her project fits that description: it is long, it has many parts, and it should continue while she is elsewhere. To use Claude Fable 5 in Claude Cowork, Anthropic's agentic AI system for knowledge work, she has to select it, because it is not the default model there.